Resending after a pause of a few seconds is the fix when Slack shows "That message didn't get through to Claude." or a notice starting "Rate-limited delivering that message". Asking an admin for a higher Claude Tag spend limit would change nothing here, because spending isn't the cause. Claude Tag (Claude in Slack) received requests more quickly than it accepts them at that moment, a condition called a rate limit.